`id` and `expires_at` are the fields of the top-level `container` object that a Claude API response contains when Claude runs code with the code execution tool. The `id` identifies the sandbox container, and `expires_at` is its expiry timestamp. Putting that ID in the top-level `container` parameter of a later request makes Claude work in the same container:

```json
{
  "model": "claude-opus-5-6",
  "max_tokens": 4096,
  "container": "<container.id from the previous response>",
  "messages": [{"role": "user", "content": "List the files you created earlier."}],
  "tools": [{"type": "code_execution_20250825", "name": "code_execution"}]
}
```

Referencing an expired container produces an error.